**Which rules cover messages exchanged with Claude in Slack**

When a team member talks with Claude inside a Slack workspace, the messages sit in Slack and do not show up in claude.ai chat history. An admin who wonders what retention rules cover those messages can look to settings the workspace already has: the workspace's Slack retention policies apply to them.